**Before I write a parser: what does one model entry in Claude's model list actually look like?**

Each item in the `data` array of the Claude API List Models response (`GET /v1/models`) is an object describing one model. An example entry for Claude Opus 5.5, trimmed to its identifying fields, reads:

```json
{
  "id": "claude-opus-5-5",
  "display_name": "Claude Opus 5.5",
  "lifecycle": "active",
  "line": "opus",
  "type": "model"
}
```

The `id` is the unique model identifier and `display_name` is the human-readable name. `line` places this model in the `opus` line, `lifecycle` shows that it is `active`, and `type` is always `model`. Read `line` from the field rather than inferring it from the `id`, and allow for null.